**Q: We're choosing between adaptive thinking and manual extended thinking for a multi-step tool agent. Does the choice affect whether Claude can reason mid-chain?**

It can. Reasoning mid-chain is called interleaved thinking: Claude thinks between one tool call and the next, including after a tool result has come back. On the Claude API, a request that uses adaptive thinking, where Claude determines its thinking allocation dynamically, gets interleaved thinking automatically. Under manual extended thinking, whether interleaving is available varies from model to model, so check support for the specific model you plan to call.

Where interleaved thinking is not enabled, Claude replies to tool results with text only and does no additional thinking until the next `user` message.